# Questions and answers: checking MCP server status in Claude Code

The `/mcp` command, typed at the Claude Code prompt, lists your Model Context Protocol (MCP) servers.

**I added the DBHub database server as `db`. How do I know it works?**
Run `/mcp` and find the `db` row. A checkmark means the server starts. You can then ask in plain language, for example "Show me the schema for the orders table" or "What's our total revenue this month?"

**Do I have to open `/mcp` to learn that a server needs sign-in?**
Claude Code shows a startup notice when at least one configured server needs authentication. It counts only the servers you can sign in to from Claude Code. Before v2.1.218, it also counted claude.ai connectors not yet connected in claude.ai, although those can be connected only from claude.ai settings.

**The notice mentioned a server yesterday and not today, though I never signed in. Why?**
A server is announced one time. Later launches omit it from the count until it has connected and needs sign-in again. For the complete list of servers awaiting sign-in, use `/mcp`.

**My remote server shows a failed connection and no OAuth flow starts. What happened?**
If the server rejected your configured `Authorization` header during connection, Claude Code doesn't fall back to OAuth. In `headers` or `headersHelper`, verify that the token is valid for the MCP endpoint, check whether a `${VAR}` reference names a variable that Claude Code reads as empty, or delete the header to use the OAuth flow.